Rafael administers Slack for a law-school clinic with a dozen channels. He wants Claude to speak only when tagged, everywhere, and has been hunting for one master switch.

Claude Tag has no such switch. **How Claude participates**, the setting that controls when Claude replies to channel messages, exists separately for each channel, with no workspace-wide or organization-wide version. Rafael has to select **Only when @-mentioned** in all twelve channels, one at a time.

Two limits matter as he does this. The setting applies to a channel's messages and has no effect on DMs. It also covers the entire channel, so if the noise comes from a single busy thread, the narrower fix is to ask Claude inside that thread, for example with `@Claude only respond when I @-mention you`.